# How to add screen sharing to a React app with `@zoom/videosdk-react`

`@zoom/videosdk-react` is the official React SDK for Zoom Video SDK. Its `src/components/` folder holds five components. Two serve video (`VideoPlayerComponent` and `VideoPlayerContainerComponent`), and three serve screen sharing (`ScreenSharePlayerComponent`, `ScreenShareContainerComponent` and `LocalScreenShareComponent`). The package's main exports live in `src/index.ts`. These steps follow the complete `VideoCall` example in the Zoom plugin's React hooks reference, kept under `partner-built/zoom-plugin` in anthropics/knowledge-work-plugins.

1. **Call the two screen share hooks.** `useScreenShareUsers()` returns the users who are currently sharing. `useScreenshare()` supplies a ref and a function that starts a share.

```tsx
const screenshareUsers = useScreenShareUsers();
const { ScreenshareRef, startScreenshare } = useScreenshare();
```

2. **Show shared screens only when someone is sharing.** The example mounts `ScreenShareContainerComponent`, the required container for screen share players, only when `screenshareUsers.length > 0`. Every `userId` in the array becomes a `ScreenSharePlayerComponent`, the component that renders a screen share stream and is told whose stream through its `userId` prop.

```tsx
{screenshareUsers.length > 0 && (
  <ScreenShareContainerComponent className="screenshare-view">
    {screenshareUsers.map(userId => (
      <ScreenSharePlayerComponent key={userId} userId={userId} />
    ))}
  </ScreenShareContainerComponent>
)}
```

For a single stream, the reference passes the first entry of the array from `useScreenShareUsers()`, which it names `screenshareusers` in that snippet: `<ScreenSharePlayerComponent userId={screenshareusers[0]} />`.

3. **Attach the local preview.** Pass the ref from `useScreenshare()` to the local component.

```tsx
<LocalScreenShareComponent ref={ScreenshareRef} />
```

4. **Start sharing from a button.** The example calls `startScreenshare` with `{ audio: true }`.

```tsx
<button onClick={() => startScreenshare({ audio: true })}>
  🖥️ Share Screen
</button>
```